An organization's switch of Claude Code Desktop from on to off, or from off to on, shows up in the Claude Compliance API activity feed (`GET /v1/compliance/activities`). Every such entry has an `actor`, and it may also carry `previous_value` and `current_value` as a boolean or null. The `type` field tells the two directions apart: `org_claude_code_desktop_enabled` means the product was enabled, and `org_claude_code_desktop_disabled` means it was disabled.